`key` and `private_key` are the secret fields of two Claude Tag Bundle credential types, and each is limited to 65,536 bytes. `key` belongs to `gcp_service_account_key`, while `private_key` belongs to `oauth2_jwt_bearer`. A larger value makes the Claude Tag API return `400` with no error code. This API is in beta, and only Claude Enterprise organizations have access to it.